A small accounting app on Claude Fable 5.2 reconciles invoices through tool calls. Its team prefers not to enable beta features, yet the agent sometimes needs a short nudge after a lookup, such as which ledger month is open. Self-clearing system messages are out, because they need the beta `mid-conversation-system-clear-at-2026-08-21`.

The Claude API offers a route without that beta: append the reminder as a `text` block after the `tool_result` blocks, inside the same user message. When the open month changes from March to April, the app adds a new reminder to the latest tool-result message and leaves the March one where it was. Claude Fable 5.2 acts on the newest copy.

The old copies must remain because of preserved thinking, which checks each `thinking` block against the messages that preceded it. Deleting or rewording the March reminder would be an edit, and the reasoning after that point would be invalidated.